**Can one Claude API call use the Excel skill, the PowerPoint skill and my own skill together?**

Yes. Agent Skills (folders of instructions, scripts and resources that extend Claude) can be combined in a single Messages API request. Put every Skill in `container.skills`, mixing Anthropic's pre-built ones with custom uploads, and include the code execution tool. This Python SDK example calls `claude-opus-5-6` for a sales-analysis-plus-presentation workflow:

```python
import anthropic

client = anthropic.Anthropic()

response = client.messages.create(
    model="claude-opus-5-6",
    max_tokens=4096,
    container={
        "skills": [
            {"type": "anthropic", "skill_id": "xlsx", "version": "latest"},
            {"type": "anthropic", "skill_id": "pptx", "version": "latest"},
            {
                "type": "custom",
                "skill_id": "skill_01AbCdEfGhIjKlMnOpQrStUv",
                "version": "latest",
            },
        ]
    },
    messages=[
        {"role": "user", "content": "Analyze sales data and create a presentation"}
    ],
    tools=[{"type": "code_execution_20250825", "name": "code_execution"}],
)
```

The `type` field marks each entry as `anthropic` or `custom`.